**Can a 5.1 model still advise a 5.2 model?**

No. A request in which Claude Mythos 5.2 or Claude Fable 5.2 does the work while Claude Mythos 5.1 or Claude Fable 5.1 gives advice is rejected with a 400 error. The fix is to set the advising model to `claude-mythos-5-2` or `claude-fable-5-2`. Since that change edits `tools`, make it in new conversations. The setting to update is the `model` value in the definition of the advisor tool, a beta feature of the Claude API.